**Worked example: matching a developer's problems to the Intuit Developer plugin**

Suppose that a developer working in Claude Code wants to build a QuickBooks integration and adds the Intuit Developer plugin from the Claude marketplace. The plugin's listing says that it works with the Intuit Developer Platform and covers workspace and app setup, sandbox management, browser OAuth (authorization carried out in a web browser), and the generation of verified QuickBooks API calls through that platform.

*Situation one: nothing is connected yet.* A first connection is a listed use of the component named `connect-to-intuit-developer-platform`. According to the listing, its job is to connect Claude Code or Codex to the Intuit Developer Platform, so a colleague who uses Codex would turn to the same component.

*Situation two: no login window appears.* A missing login window is also named among that component's uses, as is browser MCP OAuth, where MCP stands for Model Context Protocol.

*Situation three: the developer sees `needs-auth`.* This state belongs to the same component, whose description includes diagnosing platform-session access as well as making the connection.

*Situation four: the developer wants to create an app.* Here the task leaves the connection component. The plugin includes one other listed component, `build-quickbooks-app`, and creating a workspace or an app is among its listed uses.

Of the four situations, the first three match `connect-to-intuit-developer-platform` and the last matches `build-quickbooks-app`.